**Q: Same words, same token count, whatever the model. Right? Asking because our PHP service has limits that we measured on Claude Opus 4.5.**

No. The same text can take more tokens on Claude Fable 5.2 than on Claude Opus 4.6 or earlier, so numbers measured on Claude Opus 4.5 may be too low.

Work in this order:

1. Recount your prompts for Claude Fable 5.2.
2. Revisit `max_tokens`. The PHP and Java SDKs call it `maxTokens`, and the C# and Go SDKs call it `MaxTokens`.
3. Revisit any compaction triggers, meaning the thresholds at which your conversation history gets compacted.

When you choose the new `maxTokens` value, remember that on Claude Fable 5.2 the limit covers thinking as well as response text.